**Q: I've written oncology protocols for years. What does Anthropic's clinical-trial-protocol skill do about prior treatment, tissue and consent in the inclusion list?**

The clinical-trial-protocol skill (anthropics/healthcare on GitHub) gives each topic its own count. Prior treatment takes 1-2 criteria, stating either that participants are treatment-naive or that specific prior treatments are required, with washout periods specified if prior treatments are allowed.

Tissue and biomarker requirements take 0-2 criteria, if applicable. They cover tissue availability for biomarker analysis, specifying archival versus fresh biopsy and processing requirements, and any required biomarker status, with PD-L1 expression and HER2 status as examples.

Consent and compliance take two criteria. One is the ability to understand and provide written informed consent, and the other is willingness and ability to comply with study procedures and follow-up.